A sales-assistant product keeps the settings object that it used to start each conversation. To rename a conversation, it changes the title and sends the whole object back. Those renames are rejected whenever the object includes the list of credential stores.

The cause is `vault_ids`. In Claude Managed Agents (beta), vaults are the resources that hold credentials, and a session's `vault_ids` field is create-only. It belongs on CreateSession, `POST /v1/sessions`, and is rejected on UpdateSession, `POST /v1/sessions/{session_id}`.

The developer should leave `vault_ids` out of update requests and send just the new `title` for a rename. Vaults have to be chosen before the session starts, and a different set calls for a new session. In the Python SDK, `vault_ids` goes to `client.beta.sessions.create` and never to `client.beta.sessions.update`.